**Topics in "Work with thinking blocks"**

The cookbook entry "Work with thinking blocks," published by Anthropic for the Claude API, groups these skills:

- using adaptive thinking,
- reading Claude's reasoning and streaming it,
- counting the tokens that the reasoning takes.

Thinking blocks are the blocks that contain Claude's reasoning. Combining thinking with tool calls is handled in a different cookbook entry, "Use thinking with tools."